**Reusing preview code across several streams**

An application that follows the primary thread and two subagents in a Claude Managed Agents (beta) session holds three stream connections. It needs three accumulator instances, one per connection, to gather incremental text, though a single implementation serves them all. Logic that appends fragments and later replaces them with the authoritative `agent.message` works unmodified on a thread stream. The reason is that both stream kinds emit identically shaped `event_start` and `event_delta` events.